**Will attaching several Skills blow up my prompt size?**

*I assumed each Skill I add dumps its whole instruction set into context, so I've been attaching only one at a time. Is that necessary?*

That assumption is mistaken. According to the Claude Cookbook Skills tutorial published October 14, 2025, you can pack multiple Skills into one Claude request without bloating the prompt. Until a skill is actually used, it costs only its metadata, which is the name plus the description. The full instructions load only for a skill that Claude uses. On the beta Claude API with the Python SDK, list them in the `container` parameter of `client.beta.messages.create()`:

```python
container={
    "skills": [
        {"type": "anthropic", "skill_id": "xlsx", "version": "latest"},
        {"type": "anthropic", "skill_id": "pptx", "version": "latest"},
    ]
}
```